# Work queues, environment keys and per-session secrets in self-hosted sandboxes

In Claude Managed Agents, Anthropic's hosted runtime for stateful, tool-using agents, an agent runs in sessions inside a sandboxed environment. The self-hosted sandbox examples in anthropics/claude-quickstarts treat a self-hosted environment as a work queue: compute that the user runs claims sessions from it. The examples had this same shape when they lived in claude-cookbooks. What changed in the move includes the handling of credentials.

Two credentials are involved. The first is the environment key. Although the environment itself is no longer created by hand in the Console, its environment key is still minted there. The second is the per-session secret, which is given to an individual sandbox.

On Daytona, Modal and Vercel, the quickstart examples keep the environment key out of the sandbox. Each sandbox receives a per-session secret in its place, and any work item that arrives without such a secret is refused.

The `cloudflare-containers/` example is the exception. It still has to pass the environment key into the container, and for that reason it refuses all work until the user sets `ALLOW_ENVIRONMENT_KEY_IN_SANDBOX`. Setting that variable is a trade, since the container then holds the environment key. The README in `cloudflare-containers/` says when the trade is acceptable.

The two kinds of refusal therefore differ in scope. Daytona, Modal and Vercel turn away individual work items that lack a secret, whereas `cloudflare-containers/` turns away everything until the variable is set.